**Local session data under the unified HIPAA configuration**

Claude Enterprise plans offer the unified HIPAA configuration, which includes two features that run on members' own computers. Claude Code (local mode) means Claude Code in the terminal and in the Code tab of Claude Desktop. Cowork (local mode) means Cowork in Claude Desktop. Both store session data on the computer where they run, and the organization is responsible for securing and deleting it.

An automatic cleanup exists, but it runs only when a member opens the app. On a computer where the app is never opened again, the cleanup never runs. Two practices follow: full-disk encryption should stay on, and a computer should be wiped when its member leaves the organization.

Local activity can also be copied off the computer. OpenTelemetry exports local Claude Code and Cowork events to the organization's own tools, and the Business Associate Agreement (BAA) with Anthropic does not cover the exported data. In the default setup, Cowork events contain prompts, responses, and tool inputs, any of which may hold protected health information (PHI). The IT team can switch this content off, one computer at a time.

Whether a member can keep starting local Cowork tasks depends on unified Claude, the experience that combines chat and Cowork. A member who has unified Claude cannot begin a new Cowork (local mode) task, because new tasks run in the cloud. An organization that wants some people to remain on Cowork (local mode) gives them a custom role that excludes unified Claude.